Rung 5, the last step of the normalization ladder in Claude for Manufacturing's `data-consolidate` skill, strips a revision suffix so that `4471-B` matches `4471-B Rev 2`. The reasoning is that a revision is extra information, not a different part. When the rung fires, the stripped revision goes into its own column and the report states that revision data existed on one side only. The skill's `join-keys.md` puts it this way: "Stripping it to make the join work is correct; losing it is not."